# Work order template: splitting an MCP tunnel between Console and network teams

An MCP tunnel deployment on Claude Platform (research preview) divides naturally between two owners. This template defines each side and what passes between them.

**Console owner.** Works in the Claude Console and covers creating the tunnel, registering the CA certificate, retrieving the tunnel token, and attaching the upstream MCP servers to an agent.

**Network owner.** Runs the tunnel stack, including its proxy, inside the private network with Helm or Docker Compose.

**Field 1: credential mode.** Agree on this before the tunnel is created, because it moves work between the owners.

- *Programmatic access (recommended):* the stack fetches the token, then generates and registers the CA certificate automatically, so nobody does those steps by hand.
- *Manual (fully supported):* people obtain the token, generate and register the CA, and load the token and server certificate into the stack as secrets.

**Field 2: values needed in both modes.** The Console owner copies these from the tunnel detail page.

- Tunnel ID: `tnl_...`
- Tunnel domain: in the form `abcd1234.tunnel.anthropic.com`. It becomes the proxy's `tunnel_domain` and must appear in the server certificate's subject alternative name (SAN).

**Field 3: values for programmatic access only.**

- Federation rule ID: `fdrl_...`, for the Workload Identity Federation rule selected during creation.
- Organization ID: the UUID shown at `platform.claude.com/settings/organization`.

**Field 4: deploy method.** Record Helm or Docker Compose. Either one works with or without programmatic access.